`PDF too large (max 100 pages, 20MB)` is the error Claude Code gives when an attached PDF is over its page or size limit. In non-interactive form it reads:

```text
PDF too large (max 100 pages, 20MB). Try reading the file a different way (e.g., extract text with pdftotext).
```

Two approaches avoid attaching the entire file. Ask Claude to read a page range using Claude Code's Read tool, or extract the text with a tool like `pdftotext` and refer to the resulting file by its path.